**Keeping noise out of a long Claude Code session**

The longer a Claude Code session runs, the more noise builds up in it. Picture a developer who has just finished fixing a login bug and now wants to refactor the billing module. Continuing in the same chat would bring the earlier discussion along into a different job. The better move is to limit every conversation to a single task and reset at the boundary. The command for that reset is `/clear`.